**I'm new to Claude Managed Agents. Is there a way to look at a session interactively and approve or reject tool calls without building my own UI?**

Yes, the Anthropic CLI (`ant`) has a command for this: `ant beta:sessions connect`. It is an interactive session viewer with keybindings, and it includes a prompt that lets you allow or deny tool calls. Note the `beta:` prefix, which is part of the command name. The command also has a `--web` flag that provides a local viewer. That viewer comes with its own URL and lifetime rules, so check the command's page on platform.claude.com for them, along with the list of keybindings.